The SDK's helper for getting the final message is the recommended tool for assembling a streamed Claude API response that includes thinking. It ensures that every thinking block retains its `signature`, the encrypted full thinking that the API uses to verify the block and restore the reasoning on later requests. The helper's name depends on the SDK language.